**Q: A new teammate needs to be in one of our workspaces. How do I put them there from Go and then check who's in it?**

The Anthropic Go SDK handles this in the beta sub-service `client.Beta.Organization.Workspaces.Members`. `Add` takes the workspace ID and an `anthropic.BetaOrganizationWorkspaceMemberAddParams` value, sends POST /v1/organizations/workspaces/{workspace_id}/members and returns a `*anthropic.BetaWorkspaceMember`. To see the membership, `List` takes the workspace ID and an `anthropic.BetaOrganizationWorkspaceMemberListParams` value, sends GET to the same path and returns `*pagination.Page[anthropic.BetaWorkspaceMember]`.

```go
// body is an anthropic.BetaOrganizationWorkspaceMemberAddParams value
member, err := client.Beta.Organization.Workspaces.Members.Add(ctx, workspaceID, body)

// query is an anthropic.BetaOrganizationWorkspaceMemberListParams value
page, err := client.Beta.Organization.Workspaces.Members.List(ctx, workspaceID, query)
```